Collecting a credential, running an OAuth flow against a third-party service and taking a payment have one thing in common for an MCP server: the sensitive data should stay away from the MCP client. Form mode elicitation cannot serve these cases, since it gathers data in band through the client. The Model Context Protocol proposal SEP-1036, created on 2025-07-22, answers them with URL mode elicitation, which moves the interaction to a trusted URL in the user's browser. Later revisions to the protocol are not reflected in that Final proposal.